Mei leads quality testing for a fitness studio's Android app, where members join live classes through meeting screens that her developers designed themselves. An update to the underlying video library is planned, and she has to decide what to test.

The Meeting SDK Android reference in the Zoom plugin for Claude (anthropics/knowledge-work-plugins, under `partner-built/zoom-plugin`) points her to those screens. According to that reference, custom UI flows carry a higher risk of breaking than the default UI when the Zoom Meeting SDK for Android is updated. For that reason it advises validating custom UI flows after each SDK update. Since Mei's app uses a custom interface rather than the default one, her test plan should rerun those flows every time the SDK version changes.